**Q: I've got a framework upgrade that breaks down into a dozen or so separate jobs. Starting and babysitting that many Claude Code cloud sessions by hand sounds miserable. Is there something better?**

Use a project. When one body of work needs many cloud sessions, a project lets Claude start and track those sessions for you from one conversation, so you don't launch each job yourself from the Code tab in Claude Desktop. The cloud sessions run on Anthropic-managed infrastructure by default and continue if you close the app or shut down your computer. For sessions that belong to a project, you get the project's notifications instead of the desktop app's usual notification when a session finishes.